**Three Ways the Remember Plugin Carries Context Between Sessions**

The Remember plugin for Claude Code offers three mechanisms for continuity. They differ in who sets them in motion and in what they preserve.

| Mechanism | Who starts it | What it carries forward |
|---|---|---|
| Memory injection | The plugin, automatically at session start | Relevant memory from earlier sessions |
| Identity file | The user, who defines it | Consistent personality and conventions |
| `/remember` command | The user, who runs it | Project state, next steps and important context |

Memory injection is the default behavior. Each time a Claude Code session begins, the plugin places relevant memory into Claude's context without being asked. That memory comes from sessions the plugin has saved, and the plugin's marketplace listing puts the typical cost at less than $0.01 per session save.

The identity file serves a different purpose. It is a persistent file that the user may choose to define, and its role is to keep Claude's personality and conventions consistent from one session to another.

The `/remember` slash command is the deliberate option. It writes a handoff document, a concise note intended for the next session, which captures where the project currently stands, what should happen next and any important context. A user can run `/remember` to save a handoff before ending a session, or can simply start a new session and rely on the memory that the plugin injects.